**Q: Alts summary before a meeting: which Claude skill, and where does it pull the data from?**

A: The skill is the Alternative investments brief, part of the Claude for Financial Advisors plugin from Anthropic. Its data comes from iCapital or Addepar. The skill pulls a household's alternative investments from one of those systems into a meeting-ready summary and shows them alongside the rest of the portfolio. It is meant to take the place of an advisor reconciling separate statements by hand. Both iCapital and Addepar are among the partners that advisors can choose to connect during the plugin's guided setup.